**Q: How do I get the MCP Inspector to use the 2026-07-28 protocol version instead of its default?**

Add `--protocol-era modern` to the command that starts it. "Modern" is what the Inspector calls the 2026-07-28 version of MCP, which recent releases of Claude Code request and use when the server supports it. Without the flag, the Inspector uses 2025-11-25. For a Python MCP server in the browser:

```bash
npx @modelcontextprotocol/inspector --protocol-era modern python path/to/server.py
```

On the command line, place the flag after `--cli`:

```bash
npx @modelcontextprotocol/inspector --cli --protocol-era modern python path/to/server.py \
  --method tools/call --tool-name find_available_rooms \
  --tool-arg day=2027-03-02 --tool-arg hour=10 --tool-arg people=6
```

Repeat your tool calls this way and compare the results with those from the default version.